Support for `search_result` blocks, the Claude content type for citable developer documents, covers twenty models. By family, they are:

- Fable: claude-fable-5-2, claude-fable-5-1, claude-fable-5
- Mythos: claude-mythos-5-2, claude-mythos-5-1, claude-mythos-5, claude-mythos-preview
- Opus: claude-opus-5-6, claude-opus-5-5, claude-opus-5, claude-opus-4-8, claude-opus-4-7, claude-opus-4-6, claude-opus-4-5-20251101
- Sonnet: claude-sonnet-5-6, claude-sonnet-5-5, claude-sonnet-5, claude-sonnet-4-6
- Haiku: claude-haiku-5-5, claude-haiku-4-5-20251001

Two of these IDs end in a date, 20251101 for the Opus 4.5 model and 20251001 for the Haiku 4.5 model.